**We've got a federation rule set up in the Claude API, and now I'd like to attach a workspace to it and then check which workspaces it has. Which endpoints handle that?**

Both jobs use the rule's `/workspaces` path in the Claude API's beta organization endpoints, with the method choosing the action:

```
POST /v1/organizations/federation_rules/{federation_rule_id}/workspaces
GET /v1/organizations/federation_rules/{federation_rule_id}/workspaces
```

The `POST` request is Add Federation Rule Workspace, which attaches the workspace. The `GET` request is List Federation Rule Workspaces, which returns the rule's workspaces. Replace `{federation_rule_id}` with your rule's ID. Each call requires an OAuth access token with the `org:admin` scope, and Admin API keys are not accepted.